**Q: We granted the service account the right permissions, yet the receiver keeps returning 403. The call goes through a proxy. What does the On-Call Kit suggest?**

According to the deploy-rollout triage reference in anthropics/oncall-kit, a fictional worked example, a 403 on a call that "has the right permissions" has a usual cause when the caller authenticates through a proxy or impersonation hop: the receiver sees the last hop's identity, not the originator's. The question to ask is "what principal actually arrives?", not "what did I configure?" A principal here is the identity making the call. Pull the receiver's auth log, read the identity that actually arrives, and fix the grant for that principal, scoped to the one path it needs.